An operations lead at a travel agency keeps a list of the tools that staff connect to Claude. A colleague proposes a plugin for analyzing the website and ad spend, and the lead asks who makes it and whether anyone has confirmed who they are.

The plugin is Anry, and its page in the Claude marketplace answers both parts. It is made by Flowganise Pty Ltd, and its developer tier is shown as Verified. The marketplace explains the label this way: "Verified plugins come from developers whose identity Anthropic has verified."

The lead can therefore record Flowganise Pty Ltd as the developer and note that Anthropic has verified that developer's identity. The definition concerns identity. The descriptions of what Anry does, such as showing where customers are lost and what each leak costs, are the listing's own statements about the product.